Open-ended play is the only objective of one winning project from Anthropic's Built with Opus 4.7 Claude Code hackathon. Its builder said it was about learning and fun, had no product plans for it, and published the code on GitHub under MIT licensing "if anyone wants to take it further." A screenshot-based feedback loop refined how Opus 4.7's spatial reasoning produces the visuals. Claude contributed to the concept, planning and code, while the developer, Rene Hangstrup Møller, directed, architected, reviewed and made the decisions for the app, Virtual Puppet Theater.